**Step by step, what happens each time a Managed Agents client connects to a session? TypeScript, please.**

Anthropic's reference custom tool loop for Claude Managed Agents opens the stream, quits if the session is terminated, wipes its state, replays history, starts tasks once, and then reads live events:

```typescript
stream = await sessions.events.stream(session.id);
if ((await sessions.retrieve(session.id)).status === "terminated") break;
seen.clear();
calls.clear();
states.clear();
done = false;
for await (const event of sessions.events.list(session.id)) track(event);
updateTasks();
if (done) break;
for await (const event of stream) {
  track(event);
  updateTasks();
  if (done) break;
}
```

Here `sessions` is the beta sessions client, `track` updates each call's state, and `updateTasks` starts or aborts work. The stream opens before the history is listed so that no event can fall into the gap between the two.